**Timeline: Zoom User Authorization OAuth in Ten Steps**

User Authorization OAuth, grant type `authorization_code`, is Zoom's flow for SaaS apps built for other Zoom users. Users authorize the app to act on their behalf, which suits apps needing per-user access control. Before starting, the app needs a Client ID, a Client Secret and a Redirect URI that matches its marketplace app configuration. The Zoom plugin for Claude, a partner-built plugin in anthropics/knowledge-work-plugins, lays out the sequence this way:

1. The user clicks "Add App".
2. The app redirects the browser to `https://zoom.us/oauth/authorize` with `client_id`, `redirect_uri`, `response_type=code` and a random `state`.
3. Zoom shows the user an "Allow" page.
4. The user clicks "Allow".
5. Zoom redirects the browser to `{REDIRECT_URI}?code={CODE}&state={STATE}`.
6. The browser delivers the code to the app's server.
7. The server POSTs to `/oauth/token` with `grant_type=authorization_code`, `code` and `redirect_uri`, plus the header `Authorization: Basic {CLIENT_ID:CLIENT_SECRET}`.
8. Zoom returns `access_token`, `refresh_token` and `expires_in`.
9. The app stores the tokens encrypted, per user.
10. Calls to the Zoom API carry `Authorization: Bearer {ACCESS_TOKEN}`.

After step 8, two lifetimes matter. The access token lasts 1 hour. The refresh token has no single fixed lifetime: the plugin's guide says it varies, that about 90 days is common for some user-based flows, and that this should be treated as changeable behavior.